**Hosting the Agent SDK**

"Hosting the Agent SDK" is Anthropic's guidance for deploying a Claude Agent SDK agent as a service. It covers two kinds of deployment: containers and serverless. The Agent SDK is a standalone package, offered for TypeScript and Python, that embeds Claude Code's autonomous agent loop in an application, and this guidance applies when such an application is run as a service.